A time limit on slow work is one of the changes needed to move Anthropic's async tool loop tutorial for the Claude Messages API into a real application. Async tools run in the background while the conversation continues, and the limit ensures that every such call comes to an end. After replacing the tutorial's stand-in `run_tests`, which only sleeps for 10 seconds, check too that the cleanup code (`end_running_calls()` in the Python program) can still stop the new work, including any child processes that it starts.